**One debug line breaks the whole server**

While chasing a bug, a computer science student named Kofi added a print statement to his Java weather tool to see the incoming state code. After that, Claude for Desktop could no longer work with his server.

```java
// Never do this in a STDIO-based MCP server
System.out.println("state = " + state);
```

His program is a STDIO-based Model Context Protocol (MCP) server, meaning it exchanges JSON-RPC messages with the client over standard input and output. `System.out.println()` and `System.out.print()` both write to standard output (stdout), and anything written there corrupts the JSON-RPC messages and breaks the server.

Kofi must remove every call to either method and send his debug output through a logging library that writes to stderr or to files. The prohibition covers STDIO-based servers; HTTP-based MCP servers may log to standard output.